The backend of a wine-pairing app is TypeScript, yet its developer checks for prompt reuse with a separate hand-typed "hello" request, changing the greeting between attempts. The results say nothing about the app's real traffic.

To measure prompt caching on the Claude API without usage history, write a cache probe with three properties. It is built for the project's own stack, so here it is a TypeScript scratch script. It uses one representative request, such as a typical pairing question with the app's full prompt; a toy prompt can mislead because the minimum cacheable prefix is set per model. And it sends that request twice with byte-identical content, with no rewording in between.

The script prints `input_tokens`, `cache_creation_input_tokens`, `cache_read_input_tokens` and `output_tokens` for both sends and exits non-zero if the second shows zero cache reads. It spends real tokens and may execute the project's tools.